**I'm good at my work but terrible at pitching myself in interviews. Does micro1 say anything about candidates like me?**

It does. William Almeida, CRO at micro1, the recruiting company that conducts AI technical interviews with Claude, addressed this in Anthropic's case study: "We want to give everyone a voice. We know that there are tons of talent that can't sell themselves properly, so we give them the opportunity to define the areas they excel at." In other words, micro1 says its interviews let candidates name their own strengths. The case study presents this as part of giving every candidate a fair chance to demonstrate their abilities.